Before assembling a final report (Task 5), Claude must confirm that all four earlier tasks are finished. Charts (Task 4) call for both a financial model and a valuation, while valuation (Task 3) needs an existing model that can be accessed. Financial modeling (Task 2) asks only that historical financials be available, and company research (Task 1) starts with no check at all because it is independent. This per-task verification checklist belongs to initiating-coverage, an equity research skill in Anthropic's financial-services GitHub repository.